Asking for 500 messages and receiving 212, a developer at a pharmacy chain assumes the conversation ended there, and her progress bar jumps to 100 percent. The cloud Claude session actually ran much longer.

On the Compliance API's remote session messages endpoint (Claude Enterprise only), a page can close early when the response reaches its size limit. A short page says nothing about whether more messages remain. The reliable end signal is a `next_page` value of `null`.

```bash
curl --fail-with-body -sS -G \
  "https://api.anthropic.com/v1/compliance/apps/sessions/remote/cse_01WpQrStUvXyZaBcDeFgHjK6/messages" \
  -H "x-api-key: $ANTHROPIC_COMPLIANCE_ACCESS_KEY" \
  -H "anthropic-version: 2026-10-21" \
  --data-urlencode "limit=500"
```

While `next_page` has a value, she sends it back as `page` and requests again. The remote session list endpoint uses the same `page`/`next_page` scheme, so one loop design serves both. For messages, `limit` defaults to 100 and can go up to 1,000.